Only another participant's share starting or ending triggers the app's callbacks in the Zoom plugin's Windows Meeting SDK share capture example (partner-built, in Anthropic's knowledge-work-plugins repository). `Sharing_Other_Share_Begin` passes the user ID to the started callback `m_onStarted`, and `Sharing_Other_Share_End` runs the stopped callback `m_onStopped`. Five other statuses are just printed: `Sharing_Self_Send_Begin`, `Sharing_Self_Send_End`, `Sharing_View_Other_Sharing`, `Sharing_Pause` and `Sharing_Resume`.

```cpp
case Sharing_Pause:
    std::cout << "Sharing paused" << std::endl;
    break;
case Sharing_Resume:
    std::cout << "Sharing resumed" << std::endl;
    break;
```

This switch on the status value sits in `onSharingStatus`, a method of `MeetingShareCtrlEventListener`.